Speculative prompt caching is a technique that warms the prompt cache speculatively while a user is still formulating a query. Its effect is a shorter time-to-first-token, the wait before the first token of a response arrives. Anthropic shows the technique in the May 2025 Claude Cookbook recipe "Speculative prompt caching," which is tagged Responses.